**Why an installation-setting response has no ID**

Code that looks for a setting's own ID after writing a Plugin's installation setting will not find one, because a setting is addressed by the Plugin's ID plus its target. An example response from the Set Plugin Installation Setting endpoint, part of the Claude Enterprise-only Plugins API, contains `plugin_id`, `target` (such as `{"type": "organization"}`), `installation_preference`, `created_at`, `updated_at` and `type`. The `type` value is `"plugin_installation_setting"`, and the object is called `PluginInstallationSetting`.